**Q: The `FileReadOutput` type lists a `pages` array for `type: "parts"`, so I expected page images on `tool_use_result`. It's never there. Where did they go?**

In the TypeScript Agent SDK, `pages` on the `Read` tool's `"parts"` variant is in-process only. The page-image bytes are delivered as image blocks in the `tool_result` content and aren't retained on the emitted `tool_use_result`, so the `pages` key is absent there. Take the images from the `tool_result` content.

To match images to page numbers, use the optional `firstPage`. It is the document page number of the first extracted page, and it labels the page images in the `tool_result` content. The variant's `file` object carries `filePath`, `originalSize`, `count` and `outputDir`.